A reliability analyst would like the record of each machine stoppage to become a more elaborate structure, with the timing and reason fields reorganized around the diagnosis. He checks whether the plugin his plant uses is designed for that.

It is not. In the claude-for-manufacturing plugin (anthropics/claude-plugins-official), the downtime record that `breakdown-diagnosis` hands to `daily-production-report` is the MES downtime export's shape plus diagnosis fields, and the contract `downtime-record.md` says it is "deliberately not a richer object." The fields fall into two groups. The stoppage fields, such as `asset_id`, `started_at` and `duration_minutes`, are identical to an export row. The diagnosis fields, such as `leading_cause`, `safety_flagged` and `diagnosis_state`, are additive only. The restraint exists because the report already reads MES or historian export rows, and a diagnosed stoppage has to join that same log without any reconciliation.